A team that submits its Claude workload through the Batch API may wonder whether those requests can also get up to 2.5x higher output tokens per second. They cannot. A team hoping to pair that speed gain with a Priority Tier commitment gets the same answer. The feature that provides the gain is fast mode (`speed: "fast"`), and it is unavailable in both of these cases.